Running tests and validating changes can involve downloading npm packages over the internet, and a user can allow Claude to do that from its sandbox, the isolated, network-restricted environment that holds each task. The user does so by choosing the domains that Claude Code may connect to. Anthropic offers this as custom network configuration in Claude Code on the web, which is now named cloud sessions.